For `jwt_kid_not_in_jwks`, one of the reasons a Workload Identity Federation exchange can fail with `401` `authentication_error`, there are two checks, taken in order. Start with the issuer attached to your federation rule: for an Idira Secure Workload Access (SWA) JWT-SVID, the workload's SPIFFE identity token, that issuer must have the SWA issuer URL and not the URL of your Kubernetes cluster. Once the URL proves correct, turn to key rotation and caching.